**Q: We spin up a new `inc-` channel for every incident. Do I really have to pick the environment on each one?**

No. Use a channel rule with a pattern such as `inc-*`, which covers only channels whose names match. In Claude Tag (Claude in Slack), a rule goes ahead of the setting on the workspace or **Slack** page it's for. It doesn't apply in conversations that don't use rules, such as Slack Connect channels, and it doesn't replace a self-hosted environment that's limited to some members or deleted.

Without a rule, reach depends on where you choose the environment:

- **A channel**: only that channel's sessions change.
- **A workspace**: every channel in it where you haven't chosen one is covered.
- **The Slack page**: every workspace is covered.